Switching an Enterprise Frontier Safeguards (EFS) integration from one Amazon Bedrock API to another means moving the end customer's IDs. With Messages, the project ID sits in the `anthropic-workspace-id` header and `user_profile_id` in the request body. Changing to `InvokeModel` leaves the profile in the body but changes the header to `X-Amzn-Bedrock-ProjectIdentifier`. Going to `Converse` relocates both values: the project becomes `projectIdentifier` in the body, and `user_profile_id` goes inside `additionalModelRequestFields`. Streaming calls use the same placement as the non-streaming API they correspond to.